A Bedrock service role, used with AWS-managed keys, is the recommended way to authenticate to Claude in Amazon Bedrock, and it provides the most secure long-lived access. Setup is split between two people. An AWS administrator provisions the role and gives developers the `iam:PassRole` permission on the role's ARN (its AWS resource identifier). The developer passes the role, and Bedrock assumes it on the developer's behalf when the API is called.